A typo in the settings file stops a self-hosted Claude Managed Agents server outright, because the server won't start with a key that it doesn't know; its error message points to the key's location. For valid keys, the effective value follows a fixed order. The default applies when nothing is set, a value in the file replaces the default, and an environment variable, which most settings have, replaces both. For instance, `logging.format` is `text` by default, and `CMA_LOGGING__FORMAT` overrides whatever the file says.